A developer-tools team has just installed a self-hosted Claude Managed Agents server for a pull-request reviewer. The agent needs to work with a repository, reach an issue tracker through an external tool server, look things up online, and read uploaded logs. The plan is to create the agent first and sort out configuration afterward.

That order should be reversed. Five features are off after installation, and each needs a server setting:

- MCP servers
- Git repositories
- Web tools
- Environment variable credentials
- The Files API

The team sets up the ones that the reviewer uses before creating its agents. Skipping this has visible and invisible effects. An agent that names an MCP server can't be saved, while an agent with the default toolset runs without web tools and reports no error.